**Two administrators go over their Claude organization's logs**

*Marco:* Sign-outs for our contractors vanished from the Compliance API Activity Feed in mid-November, while employee sign-outs still appear. Is our export broken?

*Lena:* Look at their email addresses. On November 13, 2026, the feed stopped recording account-level activities for all members. It kept recording them only for members on a domain that the parent organization has verified. The contractors use another domain.

*Marco:* Which activities does that cover?

*Lena:* Sign-outs, account deletions, and sign-ins by email link or social login are among them. SSO sign-ins were recorded the same as before.

*Marco:* Did we lose the contractors' history from October?

*Lena:* No. Anything recorded ahead of the change stayed in the feed.

*Marco:* What brings the new events back?

*Lena:* Their domains have to be verified. Verifying a domain can affect SSO, so we should understand that effect before anyone does it.

*Marco:* My other ticket is about our customer-managed encryption key. I want to hear about it when our key management service rejects the key.

*Lena:* Organization webhooks cover that, though they're in beta. Anthropic added two event types on November 16, 2026. It sends `external_key.failed` when the key management service keeps refusing the key.

*Marco:* And how does the ticket get closed?

*Lena:* With the second event. `external_key.recovered` arrives when the key works again, so our handler can open an alert on the first event and resolve it on the second.